Wrong holdings or rules turn a law student's outline into a false map, so material recalled from memory has to be marked. When Claude has a case name and no case text, it is instructed to tag every doubtful line with `[UNCERTAIN]` or `[VERIFY]`, and the student is cautioned to keep a brief out of the outline until it has been checked against the actual case. This ban on unflagged briefing from memory is written into `/case-brief`, a skill in the law-student plugin of Anthropic's claude-for-legal GitHub repository.